Network engineer Aisha has disabled every kind of tunnelling on her company's SSH servers. When a product team asks to let Claude work on an internal server behind a gateway machine, she expects to have to reopen all of it.

Very little has to change. For SSH remote sessions in Claude Desktop, the SSH server on the session's host doesn't need to allow TCP, Unix socket, agent, or X11 forwarding, so those can stay off there. The gateway is the exception. A `ProxyJump` host, the machine that the connection hops through, must allow TCP forwarding to the SSH port of the session's host. Aisha allows that forwarding on the gateway and leaves the internal server's forwarding settings as they are.